**What is wrong with this truck?**

A shop foreman hears from a driver that a warning light came on during yesterday's run. Before pulling the truck into a bay, he wants to see what the engine reported and how much the vehicle has been used.

The Samsara MCP plugin lets him ask Claude. Its listing in the Claude marketplace says users can look up vehicles, trailers, drivers and equipment, including trips, utilization, engine data and fault codes. The answers come from live data in the connected Samsara account.

The foreman could name the truck and ask Claude for its fault codes and engine data, then ask about its trips and utilization. The same kind of lookup covers a trailer, a driver or a piece of equipment. Claude only sees what the foreman can already see in the Samsara dashboard.